`src/security.py` defines the hooks that police tool use in Anthropic's archived riv2025-long-horizon-coding-agent-demo. Every Claude SDK tool call goes through its pre and post hooks, `PreToolUse` and `PostToolUse`. Each bash command passes through `bash_security_hook`, and each file operation passes through `universal_path_security_hook`. The repository's onboarding guide names this pattern hook-based security and states: "This is the single enforcement layer — no other code path can bypass it." The README still advises anyone adapting the code to review the agent's command allowlist against their own threat model.